While tidying an old team configuration, Priya, a platform engineer, finds a line that was added to keep Claude Code's prompt cache alive longer on Amazon Bedrock. Some teammates now connect through a Claude apps gateway, and she wonders whether the line still matters.

The line sets `ENABLE_PROMPT_CACHING_1H_BEDROCK`, which is deprecated. Its replacement is `ENABLE_PROMPT_CACHING_1H`, which requests a 1-hour cache lifetime (TTL) instead of the default 5 minutes and is intended for Amazon Bedrock users, among others. One-hour cache writes are billed at a higher rate.

```json
{
  "env": {
    "ENABLE_PROMPT_CACHING_1H": "1"
  }
}
```

Priya swaps the name under the `env` key of `settings.json`. For the gateway users, the old variable was doing nothing: `ENABLE_PROMPT_CACHING_1H_BEDROCK` has no effect on Claude apps gateway sessions, even when the gateway routes to Amazon Bedrock.